# Test plan for a Python client that tops up Managed Agents budgets

The function under test changes the spend cap of a Claude Managed Agents session (beta, header `managed-agents-2026-04-01`). List cost means the session's consumption priced at public list rates, and amounts are whole US cents written as strings.

```python
def set_cap(client, session_id, cents):
    return client.beta.sessions.update(
        session_id,
        budget={
            "type": "limit",
            "max_list_cost": {"amount": str(cents), "currency": "USD"},
        },
    )
```

**Case 1: raise the cap.** Calling `set_cap(client, session.id, 500)` on a session that has consumed less than $5 should return a session whose `budget.max_list_cost.amount` is `"500"`.

**Case 2: lower the cap.** Reducing a cap is legal. The update should succeed as long as the new amount is strictly greater than the consumed list cost.

**Case 3: a cap at or below consumption.** Expect a 400 error with the message `budget.max_list_cost must be greater than the session's consumed list cost`.

**Case 4: the caller's arithmetic.** Assert that the amount passed in is at least one cent above the reported `usage.list_cost`, never the old cap plus a small step. A paused session has usually overshot the old cap, and the reported figure is rounded, so it can sit a fraction under the exact cost that the check uses.

**Case 5: a tool result is no substitute.** Send `user.tool_result` to a session at its cap. The result should be recorded with no new model request, and the session should stay paused at its budget until the budget is changed or removed.

**Case 6: the cap survives.** Assert that no code path sends `budget=None` as a way to reset the limit. A session whose budget was removed can never receive another, so keeping a ceiling requires changing it.